# Worked example: 60 transcripts through the memory_distill work request

Suppose 60 transcript files need to be distilled into a memory directory using Claude Managed Agents, Anthropic's hosted runtime for stateful, tool-using agents. Anthropic's claude-cookbooks GitHub repository has an example prompt template for this kind of job at `managed_agents/example_data/memory_distill/prompts/work_request.md`. It asks an agent to "dream" over the listed transcripts, meaning to distill what they show into memory. Followed as written, the template shapes the job like this.

**Grouping.** The last line of the prompt says: "Work through the transcripts in groups of about 20, finishing each group before you start the next." Sixty files come to roughly three groups. The figure is approximate, so a group need not hold exactly 20, but the order is firm: the second group begins only when the first is complete, and the third only after the second.

**Reading.** The prompt tells the agent that it has two predefined agents. One is the analyzer, whose job is to read one transcript and add what it learned to memory. Its unit of work is the single transcript, and this example has 60 of them.

**Tidying.** The other predefined agent is the organizer. It tidies the whole memory, and it does so once the analyzers are done.

**Packaging and reporting.** The three groups are not treated as three separate requests. The instruction is "Run this as one workflow run and tell me what happened," so the distillation of all 60 files belongs to a single workflow run, and the agent owes the requester an account of how it went.